Two hundred subtasks in the queue, ten subagents running: those are the normal ceilings for one Workflow call in Anthropic's Python example of an orchestration mode (default parallel fan-out) on the Claude API. The gap lets the model lay out a big plan while only part of it executes at a time. The PHP port runs subagents sequentially, so the simultaneous limit has no effect there. The limits are named `MAX_TOTAL_SUBTASKS` and `MAX_CONCURRENT`:

```python
MAX_TOTAL_SUBTASKS = 2 if DOC_TEST_MODE else 200
MAX_CONCURRENT = 10
```